Priya maintains a payments service, and before Claude settles on a migration plan she copies its proposal into a separate chat with a stronger model to get a second opinion. She wonders whether Claude Code can do that checking by itself.

Claude Code has a feature for this, called the advisor. The advisor is a second model, typically a stronger one, that Claude consults at key moments in a task, for example just before it commits to an approach. That matches the point where Priya currently steps in by hand.

She should not build a long-term team process on it, however. The advisor in Claude Code is deprecated, and it turns off starting in January 2027. Any habit or team checklist that depends on it needs a replacement before that date.